An overnight research run at a small investment firm produced nothing, because the one agent directing all the others failed partway through. The engineer responsible wants a design in which losing one agent doesn't end the job.

Of the designs in Anthropic's April 10, 2026 post "Multi-agent coordination patterns," shared state is the one that removes the coordinator as a single point of failure. Agents in this pattern coordinate through a persistent store that all of them read and write directly, with no intermediary managing the flow of information. If any one agent stops, the others continue reading and writing.

The post contrasts this with orchestrator systems, where a lead agent delegates to subagents, and with message-bus systems, where a router delivers published events to subscribers. In those, a coordinator or router failure halts everything.